**Q: New here. I keep seeing "WAG" in self-hosted Claude Managed Agents settings. What does it stand for, and when would I want it?**

WAG is short for workload authorization grants. The feature belongs to agent identity in self-hosted Claude Managed Agents, and it is in beta.

You want it when your agents need to call an MCP server that an authorization server protects. Without grants, you supply the token yourself. With grants, your own server obtains an OAuth access token for each agent, and that token takes the place of the one you would have supplied. For example, an agent that reads from a protected MCP server at `https://mcp.example.com/tickets` can have the server fetch its access token from the authorization server in front of it.